The `result` carried by `workflow_run.status_ended` states how a dynamic workflow run in Claude Managed Agents (beta) turned out, and this event is always the run's last status event. It is a union keyed on `type`:

```
{"type": "completed"}
{"type": "error", "error": {"type": ..., "message": ...}}
{"type": "stopped"}
```

An `error` object exists on the `error` variant alone. Note that `completed` means the workflow finished, not that the work passed. More `type` values may be added, so an unknown one should be read as a run that ended some other way.